**GET and DELETE on a single Sentry issue**

The single-issue path in the Sentry REST API takes an organization slug and the issue's numeric ID:

```
GET    /api/0/organizations/{org}/issues/{issue_id}/
DELETE /api/0/organizations/{org}/issues/{issue_id}/
```

According to the `sentry-api` skill reference in Anthropic's claude-tag-plugins repository, GET returns one issue including `stats` (24h and 30d series), `firstRelease`, `lastRelease`, `activity` and `userReportCount`. DELETE on that path deletes the issue, and the deletion is asynchronous.